An accounts-payable analyst at an insurance firm is reconciling last month's cloud invoices. Her company runs other Claude Code features through Amazon Bedrock, so she searches that invoice for the automated pull request reviews the engineers switched on, and finds nothing.

She is looking at the wrong bill. Claude Code Review costs appear on the organization's Anthropic bill, regardless of whether the organization uses Amazon Bedrock, Google Cloud's Agent Platform, or Microsoft Foundry for other Claude Code features. Code Review is billed on token usage through usage credits, separately from the plan's included usage. For invoice-accurate spend she should use the Anthropic bill itself, because the cost figures in the Code Review analytics dashboard can differ from the invoice.